`claude_artifact_published` in the Compliance API activity feed covers the publishing of artifact versions, and for artifacts created outside a chat it covers saves. It does not record changes to who can access the artifact. GET `/v1/compliance/activities` on the Claude API returns those access changes as a separate activity type, `claude_artifact_sharing_updated`, which records that an artifact's sharing settings were updated.